A secondary school science teacher stored a batch of lab recordings in MegaScenes last term and no longer remembers which ones are there. Before she stitches any of them together for a revision lesson, she wants to see what she has and check how much credit is left on her account.

Both questions are covered by Video Merger, a plugin listed in the Claude marketplace. Its main job is joining 2 to 10 videos from a MegaScenes library into one MP4, but it has two further functions. It can list the videos in the user's MegaScenes library, and it can show the user's account and credit balance. The listing is useful to the teacher because Video Merger joins videos that are already in the library, so the list shows her the recordings she can pick from. The balance display answers her question about credit.